**Running a subagent without CLAUDE.md files**

A subagent in the TypeScript Claude Agent SDK can be started without the CLAUDE.md files from the local, project and user levels, though managed policy files load for it regardless. The control is on the subagent's `AgentDefinition` within the `agents` option and is named `omitClaudeMd`; it is optional and first shipped in version 0.3.271. Code upgrading to that release should also account for a removal: the `MonitorInput` tool type lost its `persistent` field.